The QuickDesign skill (anthropics/claude-plugins-community) lists three things that Claude Code's auto mode does not permit in a paid generation. Claude may not show the plan summary after the bash call has already started, since the user then can't intervene before the spend. It may not skip the plan because "the brief was clear enough". It may not compress the script. The skill calls UGC (user-generated-content style video) without a script a guaranteed regression, so when the user supplied no quoted speech, Claude drafts a script and includes it in the plan summary.